**Q: Could we just put protected health information in one workspace of our organization with EFS on, since EFS keeps data in our own bucket?**

No. Enterprise Frontier Safeguards (EFS, in beta on Claude Platform on AWS) isn't a HIPAA-eligible service, and your Business Associate Agreement (BAA) doesn't cover it. Owning the bucket changes neither point, so protected health information (PHI) must not be sent to a workspace that uses EFS. PHI workloads belong in a separate organization that has HIPAA readiness turned on. Check one knock-on effect before you go that way: HIPAA readiness needs a BAA with Anthropic, and having that BAA rules out EFS on two other platforms.